**There seem to be two different "audiences" in the AKS plus Entra plus Claude setup. Did I create a duplicate by accident?**

No, two is expected, and they are unrelated. `api://AzureADTokenExchange` is set on the managed identity's federated credential for Azure Kubernetes Service (AKS). It is a fixed value, the audience Microsoft Entra expects on incoming Kubernetes service account tokens, so you use it exactly as written. The other audience is the app registration you created in your tenant to represent the Claude API. Its client ID (`<APP_ID>`) becomes the `aud` claim of the v2.0 token Entra issues, and that is the value Anthropic's federation rule checks in `audience`. The first governs the pod-to-Entra hop; the second governs the Entra-to-Anthropic hop.